Pulling only the tool requests out of a mixed Claude response is a one-line filter in Java. For a beta `BetaMessage` named `response` from the Anthropic Java SDK:

```java
response.content().stream()
    .flatMap(contentBlock -> contentBlock.toolUse().stream())
    .forEach(toolUseBlock -> IO.println(toolUseBlock.name()));
```

Showing the user the closing answer after the last tool round follows the same pattern with a different accessor: `.flatMap(contentBlock -> contentBlock.text().stream())`, followed by `.forEach(textBlock -> IO.println(textBlock.text()))`. The accessors that select the block type are `toolUse()` and `text()`, each flattened into the pipeline with `flatMap`.